**Entry names in `modelSettings`**

`modelSettings`, the Claude Code key for per-model options such as a saved effort level, files each entry under the model's canonical name. For Opus 5.5 that name is `claude-opus-5-5`. Claude Code then matches the other ways of naming that model to the same entry: its alias, its date-suffixed IDs, its `[1m]` form, and provider-specific IDs that Claude Code recognizes.